**I expected a name field when making a Claude API key, but the dialog is suggesting connection options I didn't ask for. Did I open the wrong thing?**

You're in the right place. After you click **Create key** on the Claude Console's API keys page, the dialog may begin by offering other ways to connect. To continue to a Developer API key, click **Somewhere else**.

From there you name the key and choose its three settings: **Expires** (how long it lasts, fixed once chosen), **Linked account** (who it acts as) and **Scope** (the workspace it works in, or **Organization** for several). If the dialog doesn't show those alternatives, you start directly with the name and settings.